**Why some Claude Code usage is missing from Anthropic's analytics**

If a team's Claude Code activity doesn't appear in the analytics dashboards or in results from the Claude Code Analytics API, check where Claude Code is running. When it runs through a cloud provider, no metrics travel from that cloud to Anthropic, so those reports have nothing to show for it. Charges arrive per token on the organization's cloud account, and the place to control spend is the provider's billing console. This arrangement holds for Claude Code on Amazon Bedrock, Google Cloud's Agent Platform, and Microsoft Foundry.